When a listener script in the email-agent demo of Anthropic's claude-agent-sdk-demos repository calls `context.notify()` and nothing happens, one cause is a missing notification callback. The TypeScript `notify` implementation acts only if a callback exists, and that callback is supplied, optionally, alongside the EmailAPI instance at the moment the listener manager is created. Both values go to the constructor of `ListenersManager`:

```typescript
this.listenersManager = new ListenersManager(
  this.emailApi,
  (notification) => this.broadcastNotification(notification)
);
```